**Q: Our study population has a lot of events that simply come with the disease. I'm new to protocol writing, so how am I supposed to handle the ones we don't plan to report the normal way?**

These are called disease-related events (DREs). Section 8.3.5 (Adverse Event Reporting) of the FDA clinical protocol template in Anthropic's clinical-trial-protocol skill asks you to list, as applicable, any DREs common in the study population (for example, expected ones) that will not be reported through the standard reporting process. Listing them is only part of the instruction. The template also asks you to describe how these events will be recorded and monitored, so the protocol still accounts for them even though they follow a different path.